To find out whether Claude Code is currently using the classic renderer or fullscreen rendering (a research preview), type `/tui` on its own and the CLI prints the active one. Moving to fullscreen from within a conversation takes `/tui fullscreen`, which stores your choice in the `tui` setting and then relaunches the CLI in that mode. If you later prefer the classic renderer again, the command that returns you to it is `/tui default`.